Your application log may show an ID on an outgoing Claude API request, and the call may succeed, yet a proxy or gateway in between can still have dropped the header. An overlooked code path can also skip it. Logs help you count end-customer requests that went out with no ID, but they can't tell you what Anthropic received, and the response never repeats the value. A separate check is required for the user profile ID.